**Platform Migration and Continuous Modernization in AWS Transform: A Comparison**

The AWS Transform plugin for Claude offers two kinds of work that begin from different questions. Platform migration starts with a known source and a known destination. Continuous modernization analysis starts with a scan of existing repositories to find what needs attention.

| Aspect | Platform migration | Continuous modernization analysis |
|---|---|---|
| Starting point | A workload on .NET Framework, mainframe COBOL, VMware, or SQL Server | The user's repositories |
| What the plugin does | Moves the workload to a defined target | Scans for tech debt, security vulnerabilities, and upgrade opportunities |
| Outcome | A migrated workload | Findings that are then remediated directly |

On the migration side, each source is paired with its own target. Java is the destination for mainframe COBOL, EC2 for VMware virtual machines, Aurora for SQL Server, and .NET 8/10 for .NET Framework.

The analysis side is defined by three categories of finding and not by source and target pairs. Its work also continues past the scan, because the plugin goes on to remediate the tech debt, vulnerabilities, and upgrade opportunities that it identifies.

A user reaches the analysis features by asking Claude. The plugin's marketplace listing gives "assess this codebase for tech debt" as the example prompt that runs continuous modernization analysis. For a request centered on security, it gives "find security vulnerabilities in my repos", which scans for CVEs and security issues.